**Q: Command-line flags always override environment variables in Claude Code, don't they? My `--effort` flag seems to do nothing.**

Not always. How an environment variable interacts with CLI flags and in-session commands varies per feature, and two common cases run in opposite directions:

- For the model, the `--model` flag and the `/model` command override `ANTHROPIC_MODEL`.
- For effort, `CLAUDE_CODE_EFFORT_LEVEL` overrides the `--effort` flag and the `/effort` command.

If `--effort` has no effect, see whether `CLAUDE_CODE_EFFORT_LEVEL` is set in your shell or in the `env` block of a settings file. On macOS, Linux or WSL, print the shell value with:

```bash
echo $CLAUDE_CODE_EFFORT_LEVEL
```

For any other variable, check its own precedence rule.